Two routes exist for taking the eligibility mark off a user profile after a customer's traffic has left Enterprise Frontier Safeguards (EFS) on Claude Platform. Developers who prefer the API send the same removal request that is described for zero data retention (ZDR); EFS needs no different one. A customer who will be served with ZDR keeps the mark, so neither route applies there. In the Claude Console, the equivalent action is switching off the profile's **EFS eligible** setting.